**Q: Do I have to tell Snowflake what kind of token I'm sending, or can it work that out?**

It can work it out. The Snowflake SQL API v2 has a header for declaring the token kind, `X-Snowflake-Authorization-Token-Type`, but the snowflake-api skill's reference in Anthropic's claude-tag-plugins repository marks it optional. Leave it off and Snowflake infers the type from the token in your `Authorization` header. If you do want to be explicit, there are three accepted values: `KEYPAIR_JWT`, `OAUTH` and `PROGRAMMATIC_ACCESS_TOKEN`. A request using an OAuth token could state it this way:

```
Authorization: Bearer ${SNOWFLAKE_TOKEN}
X-Snowflake-Authorization-Token-Type: OAUTH
```